**My script crashes on a password-protected PDF. How does the PDF skill in Anthropic's research-agent demo deal with those?**

The PDF skill's advanced reference, `research-agent/.claude/skills/pdf/REFERENCE.md` in the anthropics/claude-agent-sdk-demos repository, uses the Python library pypdf for this. It opens the file with `PdfReader`, tests the `is_encrypted` attribute, and calls `decrypt` with the password only when that test is true. Opening, checking and decrypting all sit inside one `try` block, so an exception from any of those steps is caught and printed instead of ending the script:

```python
from pypdf import PdfReader

try:
    reader = PdfReader("encrypted.pdf")
    if reader.is_encrypted:
        reader.decrypt("password")
except Exception as e:
    print(f"Failed to decrypt: {e}")
```